The metrics-review skill in Anthropic's product-management plugin tells Claude to start a metrics review with the "so what", meaning the most important thing in the review, and to lead with it. The skill also instructs Claude to always show comparisons: versus the previous period, versus the target, versus a benchmark. Its stated reason is that "Absolute numbers without context are useless."